Reading three files could take one turn with three tool calls, but a Claude API application running `claude-opus-5-6` may see fewer parallel calls if default prompting falls short. Stronger system prompt wording addresses this. The recommended text is the `<use_parallel_tool_calls>` block:

```text
<use_parallel_tool_calls>
For maximum efficiency, whenever you perform multiple independent operations, invoke all relevant tools simultaneously rather than sequentially. Prioritize calling tools in parallel whenever possible. For example, when reading 3 files, run 3 tool calls in parallel to read all 3 files into context at the same time. When running multiple read-only commands like `ls` or `list_dir`, always run all of the commands in parallel. Err on the side of maximizing parallel tool calls rather than running too many tools sequentially.
</use_parallel_tool_calls>
```